**Do pricier Claude models have bigger context windows or newer knowledge?**

*I figured Claude Fable 5.2 would hold the most context and know the most recent things, since it costs the most. True?*

Neither assumption holds. Claude Fable 5.2, Claude Opus 5.6, Claude Sonnet 5.6, and Claude Haiku 5.5 share the same limits: a 1M-token context window and 128K tokens of maximum output on the synchronous Messages API.

They do differ in reliable knowledge cutoff, the date through which a model's knowledge is most extensive and reliable. Claude Opus 5.6 and Claude Sonnet 5.6 reach October 2026. Claude Fable 5.2 and Claude Haiku 5.5 reach June 2026. Of these four models, Claude Opus 5.6 and Claude Sonnet 5.6 therefore have the later cutoff.